**Custom visuals in Claude (beta)**

Custom visuals are diagrams, charts or interactive elements that Claude builds from scratch, right in the conversation, when they would explain something better than text. A question about how something works might produce a flowchart. An uploaded CSV file can become a chart that the user can explore. In the Claude apps, custom visuals are in beta and are available on web and desktop only.